`mcp_server_errors` was added to the init event of headless stream-json output in Claude Code 2.1.219 (July 24, 2026). It listed the `--mcp-config` entries that config validation had skipped, while terminal runs printed a startup warning. The release made two more changes for diagnosing MCP (Model Context Protocol) servers. `claude mcp list` and `/mcp` began showing the HTTP status and error text when a server failed to connect, and a warning was added for MCP config values with hidden leading or trailing whitespace.